**How to automate customer incident reviews in Claude Cowork**

These steps assume that you have already drafted one customer-facing incident review with Claude Cowork and are still in that task.

**1. Give Claude your rules.** Explain your own standards for this work, such as your tone guide and your SLA-credit language. A few minutes of conversation is enough.

**2. Save the work as a skill.** A skill lets Claude run the same task with your standards from then on. Send:

```
Make what we've done in this task so far into a skill called /incident-review.
```

Review the skill, and save it if Claude hasn't already.

**3. Schedule it.** The customer document should exist before the first customer success manager asks for it. Either open Scheduled in the sidebar or ask Claude directly:

```
Set up a scheduled task for every weekday at 9am: check for any #inc- channel marked resolved in the last 24 hours, run /incident-review on it, and write the draft to Support/Incidents/<incident-id>/customer-review.md.
```

Each weekday at 9am, the task finds war rooms resolved in the last 24 hours, runs `/incident-review` on each one and writes the customer-facing draft to the incident folder.

**4. Keep the folder reachable.** When the scheduled task uses a folder on your computer, leave that computer on and awake with the Claude desktop app open so Claude can access the folder.

**5. Share the skill.** `/incident-review` now carries your template, tone guide and SLA-credit language. Once your teammates have it, every incident gets the same customer document, whichever support lead was on shift.